**How to run a manual reader test with the doc-coauthoring skill**

Anthropic's doc-coauthoring skill, in the anthropics/skills GitHub repository, includes a stage called Reader Testing, in which a new Claude instance ("Reader Claude") answers questions about your draft. Where sub-agents are not available, for example in the claude.ai web interface, you run the test yourself.

1. Work out the reader questions. The skill has Claude ask what people might type into Claude.ai when trying to discover the document, then generate 5-10 questions that readers would realistically ask.
2. Open a fresh Claude conversation at https://claude.ai.
3. Paste or share the document content. If the document is on a shared doc platform with connectors enabled, provide the link.
4. Ask Reader Claude the generated questions. For each one, instruct it to give three things: the answer, whether anything was ambiguous or unclear, and what knowledge or context the doc assumes is already known.
5. Check whether the answers are correct or whether Reader Claude misinterpreted anything.
6. Ask three additional questions: "What in this doc might be ambiguous or unclear to readers?", "What knowledge or context does this doc assume readers already have?" and "Are there any internal contradictions or inconsistencies?"
7. Return to the authoring conversation. There the skill has Claude ask what Reader Claude got wrong or struggled with, then loop back to refinement for any problematic sections.

The stopping rule is that the document is ready when Reader Claude consistently answers questions correctly and doesn't surface new gaps or ambiguities. That exit condition is identical in the skill's other approach, where Claude runs the test directly through sub-agents.